Contract quotes, party names, registered agent data and contract lifecycle management (CLM) exports come from counterparties, so an attacker could control them. Text like `=SUM(A1:A10)` would be interpreted as a formula, but written as `'=SUM(A1:A10)` it appears as plain text. Any cell holding text from a document, tool result or user paste needs this neutralizing before it goes into Excel, Google Sheets or CSV output, while computed values and controlled column headers are safe. Anthropic's tabular-review skill, in the corporate-legal plugin, calls this its formula injection defense.